The MCP contributor ladder in SEP-2148 (created 2026-01-15) operates under four guiding principles for the Model Context Protocol project. Earned Trust bases advancement on meaningful contributions, good judgment and sustained engagement, not tenure alone. Multiple Growth Pathways means several kinds of work lead to advancement. Transparency requires criteria that are explicit and consistently applied. Alignment With MCP Goals asks individual contributors to show commitment to advancing and evolving MCP project components beyond their employer's interests.